`display_name` is an optional body parameter of the Claude API's beta Update a Telemetry Destination endpoint, which edits an organization's OpenTelemetry export target. A string of 1 to 255 characters becomes the destination's new human-readable name, and `null` clears the name:

```json
{"display_name": null}
```